**Reference sheet: what the regulatory-legal `comments` skill depends on**

*Skill:* `comments`, in the regulatory-legal (Regulatory Counsel) plugin of Anthropic's claude-for-legal GitHub repository.

*Invocation:* `/regulatory-legal:comments`, with the optional argument `--decide CMT-ID`.

*When to use it:* an NPRM (notice of proposed rulemaking) has a comment window open, and someone needs to surface deadlines, decide whether to file, or record a decision.

**Files it reads**

| File | What it supplies |
|---|---|
| `~/.claude/plugins/config/claude-for-legal/regulatory-legal/comment-tracker.yaml` | All tracked NPRMs and their status |
| `~/.claude/plugins/config/claude-for-legal/regulatory-legal/CLAUDE.md` | The default comment decision owner |

**Other skills it relies on**

The reg-feed-watcher skill populates an NPRM when it is first detected, and that first detection is the trigger for the Slack notice described below.

The gap-surfacer reference skill holds three definitions that `comments` points to instead of restating: the semantics of the `comment-decision` `gap_type`, the per-send Slack confirmation rule, and the schema for comment-tracker.yaml. Claude is instructed to load gap-surfacer before doing substantive work.

**Slack conditions**

On first detection of an NPRM, the comment decision owner gets a Slack direct message. The message is conditional. The Slack MCP has to be configured, and `owner_slack` has to be set. The rule about confirming each Slack send is found in gap-surfacer, which is one of the items Claude picks up by loading that skill first.